**How to run and follow an ultrareview in an interactive Claude Code session**

Ultrareview is a research preview feature of Claude Code that sends reviewer agents to examine your branch or pull request in a cloud sandbox. It needs a claude.ai sign-in.

1. **Launch the review.** In a git repository, run:

   ```text
   /code-review ultra
   ```

2. **Confirm billing if asked.** For a paid review, Claude Code asks you to confirm usage-credits billing. You see this once per conversation. After `/clear` or any other fresh conversation, expect the question again on your next paid review.

3. **Keep working.** The review is a background task that typically needs 5 to 15 minutes. Your session stays usable, and you can start other commands in the meantime.

4. **Leave the session open if you chose to post.** When you review a `github.com` pull request and select posting the findings to it, the session has to last until the review finishes. Claude Code posts nothing if the session ends first.

5. **Check progress with `/tasks`.** The command lists running and completed reviews and opens a detail view for any of them. It can also stop a review in progress. Stopping archives the cloud session, and Claude Code returns no partial findings, so you receive nothing from the work done so far.

6. **Act on the results.** Once the review finishes, the verified findings arrive as a notification in your session. Every finding gives the file location and explains the issue, which lets you ask Claude to fix it directly.